The entity-compliance skill of the corporate-legal plugin (`anthropics/claude-for-legal`) matches entities in an uploaded registered agent report to entities in the compliance tracker by name. Near-matches are flagged for confirmation; its example is "Acme Holdings LLC" versus "Acme Holdings, LLC", probably the same entity. After processing, Claude is to report:

```
Updated [N] entities from report.

Matched: [N]
Unmatched (in report, not in tracker): [list — may need to add to entity table]
Not in report (in tracker, no update): [list — status unchanged]
```